A CI job that deploys into a single Claude API workspace and mints tokens without a custom audience needs a narrow federation rule. Name the workspace with `workspace_id`, and skip `applies_to_all_workspaces`, which is for rules that truly have to reach the organization's every workspace. Leave `audience` unset too; it's needed only where workloads request a custom audience. In Anthropic's Terraform provider, these choices are made on `anthropic_federation_rule`.